Three features are on the roadmap for a language school's admin tool: fee calculations, analysis of enrollment spreadsheets, and charts that staff can download. The developer has stubbed out three separate configurations, expecting each job to need its own setup.

One entry covers them all. Claude's code execution tool, a sandbox in which Claude runs commands and edits files, is declared identically for a plain calculation, an uploaded file or a generated file. In the Python SDK:

```python
import anthropic

client = anthropic.Anthropic()
TOOLS = [{"type": "code_execution_20250825", "name": "code_execution"}]

response = client.messages.create(
    model="claude-opus-5-6",
    max_tokens=4096,
    messages=[{"role": "user", "content": "Compute the mean of [120, 95, 143, 110]"}],
    tools=TOOLS,
)
```

The `type` field carries the dated tool version, and `name` is `code_execution`. This version needs no `anthropic-beta` header. What varies between the three features is the message content and how the app processes the response.